A portfolio operations manager is standardizing reports across three physical therapy businesses. One report puts dollar signs on visit counts, and another shows growth as a decimal. He needs one rule for all three. The datapack-builder skill in the investment-banking plugin of Anthropic's financial-services GitHub repository is meant, among other uses, for standardizing financial reporting across portfolio companies, and it fixes the formats by industry.

Its format note for healthcare and services reads: "Locations/visits are numbers, revenue per visit is currency, rates are %". Locations and visits are counts, so they appear as plain numbers with no $ sign. Revenue per visit measures money and is shown as currency. Rates such as payor mix and same-store growth are shown as percentages. All three kinds can sit in one table, because the skill gives each metric its own format when the context is mixed.